**I want a small, tightly limited edit from Claude Code in a file full of stuff I don't want touched. How do experienced users handle that?**

They state the scope in the request. There are two recommended ways to keep edits surgical in Claude Code: ask for a diff, or specify the boundary with wording like "only change X." Claude respects scope when scope is stated, so put the limit in the prompt itself.

For example, with your own file and function names:

```
In @src/config.js, only change the timeout value in loadSettings.
```

Or ask for a diff:

```
Show me a diff for renaming this variable in @src/config.js.
```

The `@` reference points Claude at the file in question, and the rest of the sentence sets how far the edit should go.